# Three questions an architect asked before approving server-side fallback

Server-side fallback retries a refused request on another Claude model through the `fallbacks` field. An architect reviewed the proposal with the developer who wrote it.

**Architect:** On which platforms can we send this field?

**Developer:** Two, and both in beta: the Claude API and Claude Models on Google Cloud (Anthropic managed). The beta header is `server-side-fallback-2026-07-01`. Where a platform doesn't take the field, we get a 400 reading `fallbacks: Extra inputs are not permitted`, and there we use client-side fallback.

**Architect:** Does that message always mean the platform is wrong?

**Developer:** No. It also appears when the request carries no accepted `server-side-fallback` beta. The beta can cause a second 400 too: sending `"default"` under the `server-side-fallback-2026-06-01` beta returns `fallbacks: Input should be a valid array`. Switching to `server-side-fallback-2026-07-01` clears both, and a list of entries is another way out of the second.

**Architect:** And which models qualify?

**Developer:** Ten of them:

- Fable: `claude-fable-5-2`, `claude-fable-5-1`, `claude-fable-5`
- Mythos: `claude-mythos-5-2`, `claude-mythos-5-1`
- Opus: `claude-opus-5-6`, `claude-opus-5-5`, `claude-opus-5`
- Sonnet: `claude-sonnet-5-6`, `claude-sonnet-5-5`

**Architect:** Our ticket tagger runs on Claude Haiku 5.5.

**Developer:** Claude Haiku 5.5 has no fallback models. Listing any for it returns this 400:

```text
'{model}' does not support the `fallbacks` parameter.
```

For the tagger we leave `fallbacks` off the request and do the retry in our own client.